Late in a release cycle, a QA engineer named Okoro is tracing failures by hand, one at a time. He wonders where he can learn how Claude might take on debugging and run several coding jobs side by side.

Those topics appear in the Agents module of the Claude Academy course "Claude with Amazon Bedrock". Its seven lessons are Claude Code in action, Enhancements with MCP servers, Parallelizing Claude Code, Automated debugging, Computer Use, How Computer Use works, and Qualities of agents. MCP stands for Model Context Protocol, the subject of the preceding module.

Okoro's two questions match Automated debugging and Parallelizing Claude Code. To get there in course order, he finishes the Quiz on Model Context Protocol and continues to Claude Code in action, the module's first lesson. The final assessment follows the Agents module.